A marketplace for freelance translators registers customers with Anthropic from two code paths. The web signup lowercases and trims email addresses before hashing them, while the mobile signup hashes them exactly as typed. The same address entered in both places can therefore yield two different values.

This undermines the purpose of `email_hash` and `name_hash`, fields in `external_user_details` on a Claude Platform user profile, the record that attributes traffic to one end customer. The hashes let Anthropic see which of an organization's user profiles share a name or an email address. The marketplace computes them itself and picks the function, but values match only when they were computed the same way.

Both signup paths should apply one hash function to every user profile and treat case and whitespace identically. For example, both could trim and lowercase the input first.